**Do computer use and browser use need different models on Bedrock?**

*A QA engineer asks:* I've heard Claude's browser tooling and its desktop tooling each have their own model list. On Amazon Bedrock, will I need two models for a test harness that uses both, and how do I turn them on?

One model list covers both. On `bedrock-runtime`, the computer use and browser use toolsets work on the same models. That list is limited to select Claude models, so verify that yours is supported for Amazon Bedrock (`bedrock-runtime`). Both toolsets are available through the InvokeModel API. To enable one, add an entry to the request's `tools` array with the matching type: `computer_toolset_20260801` for computer use, or `browser_toolset_20260801` for browser use.